# Self-Test: Reading a Managed Agents Session Request

Study this `POST /v1/sessions` body for Claude Managed Agents (raw HTTP, beta `managed-agents-2026-04-01`), then work through the five exercises.

```json
{
  "agent": { "type": "agent", "id": "agent_abc123" },
  "environment_id": "env_abc123",
  "async_tools": { "type": "enabled" },
  "resources": [
    {
      "type": "github_repository",
      "url": "https://github.com/owner/repo",
      "mount_path": "/workspace/repo",
      "authorization_token": "ghp_...",
      "checkout": { "type": "branch", "name": "feature-branch" }
    }
  ],
  "budget": {
    "type": "limit",
    "max_list_cost": { "amount": "4000", "currency": "USD" }
  }
}
```

**1. A teammate says the request is broken because `agent` has no `version`. Is it?**
It is valid. The object form works without `version`, and it also works as `{"type": "agent", "id": "agent_abc123", "version": 1}`.

**2. Where is the code mounted, and which branch is checked out?**
The repository lands at `/workspace/repo`, set by `mount_path`. The `checkout` object selects `feature-branch`, and `authorization_token` supplies the GitHub token.

**3. Should the `github_repository` object move into the `POST /v1/agents` body?**
It should stay. Repositories are attached through the session's `resources` array when the session is created.

**4. Is the spend cap $4,000?**
The cap is $40.00. The `amount` is in cents and is sent as an integer string, so `"2500"` would be $25.00.

**5. The session's work pauses at `budget_reached`. What restarts it?**
A budget update sent to `POST /v1/sessions/$SESSION_ID` resumes the work once it is accepted. The new cap must be greater than the list cost consumed so far. This body raises it to $60.00:

```json
{ "budget": { "type": "limit", "max_list_cost": { "amount": "6000", "currency": "USD" } } }
```